A design researcher is planning a new service for gig drivers, and her client has already decided that the answer is a chatbot. She would like a case in which a team began with the problem and left the technology open.

Ask Aya, the AI support tool that the National Domestic Workers Alliance (NDWA) built on Claude, began that way, according to NDWA Co-founder and President Ai-jen Poo. She told Anthropic that NDWA ran a discovery process with a thousand workers to hone in on the problem it wanted to solve, and that at the beginning it was not even sure the solution would be AI. Worker involvement went beyond that stage. Poo said that workers helped shape the questions that were tested, picked the logo and the name, and trained the AI from the beginning.